**Where the request goes and where the draft lands**

To turn a Slack conversation into a document, ticket or page, the place to ask is the conversation itself. Posting the request in the relevant thread or channel tells Claude which discussion to read, and both the progress updates and the finished draft come back in that thread. What the draft turns out to be depends on what the message asks for. This `@Claude` message is how a user gets an artifact, meaning a generated document, page, chart or file, from Claude Tag.